Growth at a construction-equipment rental firm raises a question. Claude in claude.ai already reaches the fleet-availability MCP server through software on one Linux machine, and the engineer wants more of it running. Does the Owner start over from the beginning?

An existing Claude Enterprise MCP tunnel is reused, and there are two paths.

**One more host beside a running Docker Compose install:** The engineer follows the "Add a host" procedure instead of the full setup. It copies the first host's files.

**Another install of the same tunnel:** The Owner doesn't click **Create tunnel**. She opens the existing tunnel's page in claude.ai and creates a new connect token, the credential a tunnel client connects with, naming it for this install. The new install uses the same tunnel ID and domain.

The firm only wants a second machine next to the first, so the engineer adds a host.